**Q: I figured an empty `allowedProviders` list in Claude Code's managed settings meant "no restriction". Why can nobody start a session?**

An empty list means the opposite: no API provider is permitted. With `allowedProviders` set to an empty list in managed settings, Claude Code prints:

```text
Your organization's managed settings allow Claude Code to use no API provider at all (allowedProviders is an empty list), so it cannot start on this machine.
```

A list in which every entry is unrecognized leads to the same message with a different parenthetical, `(allowedProviders lists only unrecognized entries)`. That detail tells you whether the list is empty or holds only values Claude Code doesn't recognize. As the administrator, check the message's lines starting `Admins:`, which name the entry to add or the value to pin.